Renewing a Claude API access token is the Anthropic SDK's job, and so is the exchange at `POST /v1/oauth/token`. An Azure workload only provides its Microsoft Entra token through one option, and if that option accepts a provider, the SDK calls the provider anew at every refresh. Java names the option `IdentityTokenConfig` and Rust `.identity_token()`. Go uses `option.WithFederationTokenProvider()`, C# `IdentityTokenProvider` and PHP `identityProvider`. In TypeScript it is `identityTokenProvider`, and in Python `identity_token_provider`.